An independent consultant is preparing a setup checklist for a client, a bicycle parts manufacturer that runs its business on NetSuite. He has picked a Claude-compatible add-on that guides AI assistants working with NetSuite, and he has two questions to settle: what comes inside it, and whether the client needs anything else before the assistant can reach its records.

The add-on is the NetSuite AI Companion plug-in, and its Claude marketplace listing answers both. What comes inside is a skill named `netsuite-ai-connector-instructions`. What else is needed is the NetSuite AI Connector Service, which the plug-in requires to access NetSuite data.

His checklist gets two separate lines as a result. One is the NetSuite AI Companion plug-in, which includes the skill. The other is the NetSuite AI Connector Service, because without it the plug-in's requirement for accessing NetSuite data is not met.